To keep long sessions manageable, a recipe-database cleanup agent drops its oldest messages and inserts a summary. The developer then tells Claude how much allowance is left by subtracting everything in her token log, including the summary and the recent messages she kept. Claude finishes early.

She is charging some tokens twice. Her agent uses a task budget, the Claude API's beta token countdown for agentic loops (header `task-budgets-2026-03-13`, models including `claude-sonnet-5-6`). After client-side compaction, `task_budget.remaining` in `output_config` carries the unspent budget forward.

The amount to subtract from `total` is the usage of all messages removed from the history so far. Anything still present in the messages she sends stays out of the subtraction, because the server counts those tokens itself. That exclusion covers both the recent messages and the summary she added. After a second compaction, the figure includes messages removed in both rounds.